A developer joins a team that builds a spreadsheet-cleaning assistant. While tidying the Messages API client, she finds the string `advisor-tool-2026-03-01` sent with requests in which a cheap model gets planning help from a smarter one. It looks like leftover configuration, and she considers deleting it.

That string is a beta header and should stay. On Claude Platform, beta headers open access to experimental features and new model capabilities that have not yet become part of the standard API. This one belongs to the advisor tool, a beta feature that lets a faster executor model consult a higher-intelligence advisor model for a plan or course correction during generation. Because the advisor tool is in beta, the Messages API requires the header for its use. She should keep `advisor-tool-2026-03-01` on the requests whose `tools` include a tool of type `advisor_20260301`.